# Design Note: Token Planning for a Thinking, Tool-Using Client

**Scope.** This note covers a Python service that calls Claude Sonnet 5.5 through the Anthropic Python SDK with tools and adaptive thinking. It records how the service measures input tokens and sets its output limit.

**Measuring input.** The SDK method `client.messages.count_tokens` takes a model and a message list, and its result reports the figure in `input_tokens`. The `tools` argument is optional; supplying it brings the tool definitions into the count. The service wraps both cases in one helper:

```python
MODEL_NAME = "claude-sonnet-5-5"

def count_tokens(messages, tools=None):
    if tools:
        response = client.messages.count_tokens(model=MODEL_NAME, messages=messages, tools=tools)
    else:
        response = client.messages.count_tokens(model=MODEL_NAME, messages=messages)
    return response.input_tokens
```

**Sizing the output limit.** `max_tokens` covers more than the text that the user reads, because thinking tokens count toward it as well. The limit therefore has to leave headroom for reasoning. The service adopts 16000, the value used in the Claude Cookbook notebook on extended thinking with tool use.

**Setting effort.** Effort determines how hard Claude Sonnet 5.5 thinks and is passed inside `output_config`. The accepted values are `low`, `medium`, `high`, `xhigh` and `max`, with `high` as the default. The service states its choice, `xhigh`, explicitly in each request.

**Resulting request.** With `client` created by `anthropic.Anthropic()`, `tools` as the list of tool definitions and `user_message` as the user's turn, these decisions meet in a single Messages API call:

```python
response = client.messages.create(
    model=MODEL_NAME,
    max_tokens=16000,
    thinking={"type": "adaptive", "display": "summarized"},
    output_config={"effort": "xhigh"},
    tools=tools,
    messages=[user_message],
)
```